**Q: Is there a list somewhere of which MCP clients work with which extensions? I found one that seems to have the wrong info for my app, so I assume I have to email someone at the project.**

The list is the Extension Support Matrix in the Model Context Protocol (MCP) docs. It shows, client by client, which official MCP extensions each one supports. You don't need to email anyone. The matrix is maintained by the community, so you correct an inaccurate entry, or add or update information, by submitting a pull request to the `modelcontextprotocol/modelcontextprotocol` repository on GitHub. The same route applies when you build an MCP client and implement an extension: after meeting the extension's protocol requirements, you open a pull request to update the matrix.